`BedrockBackend`, found in `com.anthropic.bedrock.backends`, is the class that points an Anthropic Java SDK client at Amazon Bedrock. `BedrockBackend.fromEnv()` is passed to the `backend` method of the `AnthropicOkHttpClient` builder. Requests then go through `client.messages().create(params)` and name a Bedrock model ID.

```java
AnthropicClient client = AnthropicOkHttpClient.builder()
    .backend(BedrockBackend.fromEnv())
    .build();

MessageCreateParams params = MessageCreateParams.builder()
    .model("global.anthropic.claude-opus-4-6-v1")
    .maxTokens(1024L)
    .addUserMessage("What is the capital of France?")
    .build();

Message response = client.messages().create(params);
```

Models numbered 4.6 or lower, like this one, call for SDK version 2.x.